**Running in bypass mode, yet Claude Code stopped to ask me before finishing an MCP server sign-in. Why?**

Claude Code 2.1.323 changed the tool Claude uses to complete an MCP server sign-in so that it asks you to confirm. The confirmation applies even in bypass mode and auto mode, so the prompt you saw is expected behavior. There are also situations where nobody can be asked at all, and `dontAsk` mode is the changelog's example. In those cases, do the sign-in through the `/mcp` command instead of leaving it to Claude's tool.